**Amazon Redshift Data API endpoint**

The Amazon Redshift Data API is reached at one regional endpoint, `https://redshift-data.${AWS_DEFAULT_REGION}.amazonaws.com/`, where `${AWS_DEFAULT_REGION}` stands for the AWS region. According to the redshift-api skill in Anthropic's claude-tag-plugins repository, every call is a `POST /`, whatever the action, and carries these two headers:

```
Content-Type: application/x-amz-json-1.1
X-Amz-Target: RedshiftData.<Action>
```

`<Action>` is replaced by the action name, for example `ExecuteStatement` or `DescribeStatement`.